Priya volunteered to lead a handful of Model Context Protocol (MCP) contributors building a shared implementation. A community moderator has just messaged her asking how things are going, and she isn't sure whether she owes an answer or how much output counts as enough.

Her team is an MCP Working Group, and SEP-1302 (an MCP proposal created 2025-08-05, now Final and kept as a historical record) sets two expectations. First, the group must either make progress at least monthly towards one or more SEPs (MCP proposals) or spec-related implementations, or hold maintenance responsibilities for a Project. Meeting either condition is sufficient. Second, the Facilitator, the informal role that shepherds or speaks for the group, is responsible for fielding status update requests from community moderators or maintainers.

As Facilitator, Priya should reply, pointing to the past month's progress on the implementation.